**The `type`, `error` and `abort_when` keys of Claude Code plugin eval mock files**

`type` in the frontmatter of a mock file, which answers a mocked MCP tool in `claude plugin eval` (Claude Code v2.1.269 or later), defaults to `fixed`: the body is returned as written. With `type: agent`, the body becomes instructions for the judge model, which acts as the server for the run and sees earlier calls as history. `error` applies to `fixed` only, defaults to `false`, and when `true` returns the body as a tool error. `abort_when` applies to `agent` only, is unset by default, and lists in prose the only conditions that allow an abort.

```markdown
---
type: fixed
error: true
---
Repository not found.
```